**Placing entry boxes from a PDF's structure**

The pdf skill in Anthropic's anthropics/skills repository includes FORMS.md, a file of instructions for filling PDF forms. When a form has no fillable fields, Claude adds text annotations, and each one needs an entry box, the rectangle where the text will go. The preferred method, Approach A (Structure-Based Coordinates), derives these boxes from form_structure.json, the file of labels, lines, checkboxes and row boundaries that `extract_form_structure.py` produces.

A text field's box is calculated from its label and surroundings:

- entry x0 = label x1 + 5, which leaves a small gap after the label
- entry x1 = the next label's x0, or the row boundary
- entry top = the same as the label's top
- entry bottom = the row boundary line below, or label bottom + row_height

Checkboxes need no arithmetic. Their rectangles are copied directly from form_structure.json:

```
entry_bounding_box = [checkbox.x0, checkbox.top, checkbox.x1, checkbox.bottom]
```

These rules only help with elements that the extraction found, and FORMS.md warns that it may not detect everything. Only square rectangles are recognized as checkboxes, so circular checkboxes can be missed. Complex graphics, meaning decorative elements or non-standard form controls, are another common gap, and faded or light-colored elements may not be extracted either.

If Claude sees a form field in the PDF page images that is absent from form_structure.json, it is told to use visual analysis for that specific field. This follows the Hybrid Approach, which keeps structure-based coordinates for the detected fields and estimates the missing ones from images.